"Who changed the assistant's instructions last Tuesday?" Nobody at the museum-guide startup can answer. Their PHP app uses Claude to write exhibit descriptions, and the assistant's settings were last edited from a throwaway script that left no history.

For Claude Managed Agents, the recommended practice is to define agents and environments as files kept under version control. An agent carries the `model`, `system` and `tools` settings, and an environment is what a session is started with alongside the agent. The files are synced to the platform with the Anthropic CLI:

```bash
ant apply
```

Because the definitions are ordinary files in the repository, the startup can trace each edit through its commit log. The PHP application keeps the stored agent ID and uses it with `$client->beta->sessions->create`. Creating these resources in code is reserved for situations that demand programmatic provisioning.